A fintech engineering manager wants to stop Claude from pushing to certain GitHub repositories, and he wonders whether the same host list can switch off searching the web. He starts drafting block rules for both.

Neither rule would work. Claude Tag domain entries are allow and block rules in a Bundle, managed through the Claude Tag API (beta, Claude Enterprise organizations only), and they cover only traffic passing through Agent Proxy. In an Anthropic-hosted environment, API requests to GitHub and Git operations on GitHub are outside their scope. What governs those is the set of repositories that Claude can use, so that set is what the manager should change.

Web search is also uncovered. It runs on Anthropic's servers, so no network setting controls it: neither a domain entry nor the environment's network access setting.